**I built a `ProxyAgent`. Which client option takes it?**

*Node.js 24, Anthropic TypeScript SDK. I expected a top-level proxy argument on the constructor.*

It goes one level down. The SDK changes proxy behavior through custom `fetchOptions`, an object that adds runtime-specific options to requests. On Node.js, the key for an `undici.ProxyAgent` is `dispatcher`:

```typescript
import * as undici from "undici";

const client = new Anthropic({
  fetchOptions: {
    dispatcher: new undici.ProxyAgent("http://localhost:8888")
  }
});
```

Check your `undici` version before running this. It should be 7 (`npm install undici@7`), since on Node.js 22 and 24 the `ProxyAgent` from `undici` 8 doesn't work with the built-in `fetch` that the SDK uses. Bun and Deno use other keys in `fetchOptions`, so `dispatcher` is the Node.js form.